**I know `roles/claude.user`, but where are the rest of the access details written down?** *I'm the Google Cloud admin for a team adopting Claude Models on Google Cloud (Anthropic managed).*

Use the IAM permissions reference for this offering:

https://platform.claude.com/docs/en/api/claude-models-on-google-cloud-anthropic-managed-iam-permissions

It covers three subjects: permissions, roles, and audit log types. The permissions are the IAM permissions that the `claude.googleapis.com` service defines, and roles such as `roles/claude.user` are what you grant to identities that call Claude.

The audit log types relate to Cloud Audit Logs, where each API route belongs to either Data Access logs (off by default) or Admin Activity logs (always on). The reference gives log types by route, with one gap: some organization-level routes that Admin Activity logs cover aren't listed there.